# Glossary: terms that decide how a Claude API organization gets HIPAA readiness

**HIPAA readiness.** An Anthropic arrangement under which an organization with a signed agreement can process protected health information (PHI) through eligible Claude API features.

**Standard BAA.** Anthropic's own Business Associate Agreement. An eligible organization that can accept it as written enables HIPAA readiness itself, in the Claude Console.

**Negotiated BAA.** A custom agreement. Organizations that require one work with their Anthropic account team instead of using the self-serve route.

**ZDR arrangement.** A zero data retention agreement with Anthropic. An organization that has one cannot use the self-serve HIPAA configuration in the Console. The HIPAA Implementation Guide, at `https://trust.anthropic.com/resources`, describes how the BAA applies to an organization with ZDR.

**Enterprise Frontier Safeguards (EFS).** A separate data handling arrangement (EFS ZDR is in beta). EFS is not a HIPAA-eligible service and the BAA does not cover it, so PHI must never be sent to a workspace that uses it.

**No-PHI record.** The record Anthropic adds when a company, in order to get EFS for an organization, confirms that the organization doesn't process PHI. It closes both the standard and the negotiated route for that organization. Workloads that process PHI go in a separate organization.

**HIPAA compliance card.** The Console control for self-serve enablement. For an organization admin, its state shows the next step:

| State of the card | Next step |
|---|---|
| **Enable** button disabled | Contact Anthropic support or the account team |
| Hidden because of a no-PHI record | Use a separate organization for PHI |
| Missing for another reason | Contact the Anthropic sales team; Anthropic executes the BAA and enables HIPAA readiness |